One developer at an energy utility has been assigned to roll out safeguards for a field-report assistant. She can sign in to the Claude Console but can't create AWS resources, and she needs to know whom to invite to the kickoff meeting.

Enterprise Frontier Safeguards (EFS), a beta feature on Claude Platform on AWS, calls for three kinds of people:

| Who | Their part |
| --- | --- |
| Cloud admin | Runs a setup file from the Claude Console. The file creates the Amazon S3 bucket and a key, and gives Anthropic access. |
| Organization Admin | Works in the Claude Console to connect the bucket, turn on EFS for each workspace, and attach any key. |
| Reviewers | Review Safety Cases. |

The two admins carry out the setup, and the reviewers' work continues afterward. Reviewers are needed because customer-owned storage requires Anthropic Human Review to be off.